By default, a Claude Enterprise organization does not have endpoint checking of uploaded files switched on in claude.ai. The feature starts in the off state, and as of Anthropic's December 4, 2026 announcement it is a beta release. It is known as file checks for Inference hooks, and once enabled it lets the organization's endpoint deny a covered upload before Claude stores the file.